**When reading the Claude for commerce shopping agent, I noticed some instructions are in skills and others are in the system prompt. What's the dividing line?**

Frequency of use. Rules that the agent needs on most turns stay in the system prompt: grounding (stating facts such as prices only from tool results), cart and checkout semantics, and presentation.

The more situational material is packaged as five skills that load on demand:

- search and discovery
- purchase research
- planning toward a goal
- customer care
- memory and personalization

So guidance on planning a trip's worth of items lives in a skill that loads when it's needed, while the rules for handling the cart are in the system prompt throughout.